**Isolated environments are still advised for automatic permissions in Claude Code**

An isolated environment remains Anthropic's recommendation even when a classifier checks Claude Code's tool calls before they run. Such checking carries less risk than bypassing permissions with `--dangerously-skip-permissions`, but by Anthropic's own account some risk is left. This advice, given on March 24, 2026, applies to the permissions mode called auto mode.